**Q: The Zoom plugin's guide recommends GetMessage for main loops, so its complete Windows example must use GetMessage there too?**

It doesn't. The main application loop in the Zoom plugin's complete Windows Meeting SDK example pumps messages with the non-blocking `PeekMessage(..., PM_REMOVE)`. When it sees `WM_QUIT`, it sets the exit flag and breaks out. Each iteration leaves room for other work and sleeps 100 milliseconds.

```cpp
while (!g_exit) {
    MSG msg;
    while (PeekMessage(&msg, NULL, 0, 0, PM_REMOVE)) {
        if (msg.message == WM_QUIT) {
            g_exit = true;
            break;
        }
        TranslateMessage(&msg);
        DispatchMessage(&msg);
    }

    // Do other work
    std::this_thread::sleep_for(std::chrono::milliseconds(100));
}
```